# Worked example: sharing two MCP servers with a Claude Code team

Priya wants everyone on her team to have the same two MCP (Model Context Protocol) servers in Claude Code: the hosted Claude Code docs server and Playwright, which gives Claude a browser. Server entries have the same JSON format in every Claude Code configuration file, whether the scope is local, project or user. She picks the project-scope file, `.mcp.json`, because it is checked into the repository and doubles as configuration-as-code.

In the project root she creates:

```json
{
  "mcpServers": {
    "claude-code-docs": {
      "type": "http",
      "url": "https://code.claude.com/docs/mcp"
    },
    "playwright": {
      "type": "stdio",
      "command": "npx",
      "args": ["-y", "@playwright/mcp@latest"]
    }
  }
}
```

The docs server is reached over HTTP, so its entry gives the endpoint in `url`. Playwright runs as a local stdio process, so its entry names the program in `command` and `args`.

Claude Code reads `.mcp.json` when it starts, so Priya opens a new session after saving. She approves the servers when prompted, runs `/mcp`, sees both as connected, and commits the file.

Her teammate Marco clones the repository and starts Claude Code, but he dismisses the approval prompt by accident. To bring it back, he runs this command and then restarts Claude Code:

```bash
claude mcp reset-project-choices
```

The prompt appears again on the restart. Marco approves the servers and checks `/mcp` to confirm that they show as connected.